Implementing an MCP client is work that a Messages API integration can skip. When the goal is to let Claude call tools that live on a remote Model Context Protocol (MCP) server, the connection can be made straight from the API request instead of through a client that the developer builds. Claude Platform offers this direct integration as a beta feature called the MCP connector.